**Fellow.ai on the Claude marketplace: five tools, right? Names?**

Right, five. The Fellow.ai listing in the Claude marketplace gives these names under its Tools heading:

```
get_action_items
get_meeting_participants
get_meeting_summary
get_meeting_transcript
search_meetings
```

Four of them begin with `get_`, and their names refer to action items, participants, a summary and a transcript. The fifth, `search_meetings`, is the only one that begins with `search_`. Fellow.ai is described on that listing as connecting Claude to your meeting ecosystem, letting you search transcripts, draw key insights from summaries and track action items with natural-language queries.